**I've done enough analysis to distrust a two-variable scatter. Can Claude test whether a relationship survives once I account for something else?**

You can ask Claude to split the scatter plot by a third variable. After charting a CSV in the Claude app and opening the scatter for a pair, name the variable and the subgroup that you care about. With student survey data, the follow-up could read:

```text
Split the attendance-GPA relationship by study hours. For students in the top quartile of study time, does attendance still predict GPA?
```

The split shows whether the pattern holds within that group. This check is worth running because a striking correlation can be real, a confound, or a quirk of the sample, and you decide which reading holds up.